A support engineering team labels each Claude project with a ticket number in a free-text field. After many projects, Raj's script starts failing with HTTP 400 and `too_many_unlisted_tag_values` whenever it sends a fresh number.

Update Project Tags (Claude Admin API, beta for eligible Claude Enterprise organizations) returns that code when a tag key that accepts any value has hit its limit on different values that aren't on its list. Raj has three ways forward. He can reuse a value the key has had before. He can store the ticket number under another tag key. Or he can ask an owner to switch the key to a list in claude.ai's settings and add the value to that list. Since ticket numbers are new each time, reusing old values won't fit his case, so the other two options are the practical ones.